**`tool_change` events, `mid-conversation-tool-changes-2026-07-01` and `updates` in the Anthropic Java SDK**

`tool_change` events arrived in Anthropic Java SDK 2.52.0 (2026-07-24) together with tool addition and removal blocks. That version also expanded the client-side fallback credit token types and added a server-side fallbacks default option. The `mid-conversation-tool-changes-2026-07-01` beta followed in version 2.53.0 (2026-08-07). The `updates` thinking display mode, a beta feature, was added in version 2.58.0 (2026-08-26).